**Summaries of thinking trickle in while the model reasons, so my client can treat them as a sign of life. That holds for every Sonnet, doesn't it?**

It holds for Claude Sonnet 5.5 but not for Claude Sonnet 5.6. With `display: "summarized"`, Claude Sonnet 5.5 streams each summary during the reasoning. Claude Sonnet 5.6 sends each summary only after the reasoning has ended, and the rest of the response streams as before.

The Claude API returns no error for this difference, so nothing flags it when you change models. A streaming client that counts on mid-reasoning summaries needs an update: show the user some progress during the wait, and make sure that the wait doesn't trigger a timeout.